**Four properties to check before merging a host into a Claude Tag domain entry**

Action, ports, methods, and paths determine whether an existing domain entry is a suitable home for another host. If all four are what you want for that host, add it there and no extra entry is needed. If no entry fits, delete one to make room. This choice arises when a Bundle is full and the Claude Tag API (beta, Claude Enterprise only) answers with `domain_limit_exceeded`.